**Q: We've tuned our prompts and agent code for Claude Opus 4.8 over a long time. Moving to Claude Fable 5 is just a model swap, right?**

Don't assume so. Claude Fable 5 behaves differently from Claude Opus 4.8 in several ways, and those differences might call for changes to your prompts or your scaffolding, meaning the harness code and tooling around the model. Turn length is one example: requests on hard tasks can run for many minutes at higher effort settings.

The migration is also a good moment to audit what you have accumulated. Because Claude Fable 5 is considerably more capable, go through your existing instructions, tools, and guardrails and decide which of them are still needed.